**Q: My Shopify store is connected. When canva-creator looks at my products at the start, it's only reading, and not copying my catalog into Canva, correct?**

Correct. With a Shopify or Square storefront connected, the canva-creator skill in Anthropic's small-business plugin tells Claude to read the product list first, taking titles, image URLs and prices for every product the brief names. That list becomes the starting photo inventory, and Claude asks you only about products the store has no image for. The pull is read-only. Nothing is uploaded to Canva until step 5 of Stage 2, the asset inventory, and even then the upload covers only the images needed for the slots in the calendar you approved.